Late in a shift, an IT operations technician wants to check one role from a terminal without writing a program. He has the role's ID and an API key in his shell, and he needs to know how to present the key.

Get RBAC Role, a beta organization endpoint of the Claude API, retrieves a role-based access control (RBAC) role by ID, and a single curl command is enough:

```bash
curl https://api.anthropic.com/v1/organizations/rbac_roles/$RBAC_ROLE_ID \
    -H 'anthropic-version: 2026-10-21' \
    -H "Authorization: Bearer $ANTHROPIC_API_KEY"
```

He sets `RBAC_ROLE_ID` to the role's ID and `ANTHROPIC_API_KEY` to his key. The key travels as a Bearer token in the `Authorization` header, meaning the word `Bearer` followed by the key. The `anthropic-version` header is optional. The command is useful only within Claude Enterprise organizations, the sole audience of the RBAC Roles API.